**We have two bits of code touching `amazon-bedrock-invocationMetrics` frames: one service throws them away, another reads them. What do I do with each when we go to the `anthropic` Python SDK 1.x?**

Delete the filter in the first service. On 1.x, Bedrock streaming skips event types that the SDK does not know, and this frame is one, so it never reaches your loop and the filter is dead code.

The second service is the real decision. It consumed the invocation metrics in those frames, and on 1.x it loses them because the frames are no longer yielded. Raise that with the service's owners as part of the upgrade. The SDK asks users who depend on these metrics to open an issue.